The owner of a craft brewery codes a little on weekends and wants Claude to analyze fermentation logs. She has instructions, a toolset and an MCP server connection in mind, and wonders where to put them and what to write down afterwards.

In Claude Managed Agents (beta), they go into the agent, a persisted configuration made with `POST /v1/agents`, or `agents.create()` in the SDKs. The fields `model`, `system`, `tools`, `mcp_servers` and `skills` all live there. She makes the call once and keeps two values from the response, not one:

```python
# AGENT_CONFIG holds model, system, tools, mcp_servers, skills
agent = client.beta.agents.create(**AGENT_CONFIG)
save(agent.id, agent.version)  # her own storage helper
```

The Python snippet saves `agent.id` because every session must reference the agent, and `agent.version` because a session can pin an explicit version with `{type: "agent", id, version}`.